To cover safety reporting in a draft trial protocol, Claude is instructed to give the most space, 80 lines, to serious adverse event reporting (8.3.6), followed by about 50 lines on adverse event reporting (8.3.5), 40 on pregnancy (8.3.9), and 30 each on reporting events to participants (8.3.7) and events of special interest (8.3.8). These targets come from `04-protocol-operations.md`, Step 4 of the clinical-trial-protocol skill in Anthropic's anthropics/healthcare GitHub repository. The resulting document remains preliminary: it carries no FDA or IRB (institutional review board) approval and does not count as medical, legal or regulatory advice.